Sales trainees rehearse calls with a simulated customer running on Claude Opus 4.5. The app uses two tricks. When a coach raises the difficulty, it reassembles the whole transcript under new instructions. It also writes the first words of each customer reply itself to keep the tone curt.

Moving to Claude Fable 5.2 changes both. Code from Claude Opus 4.7 or earlier that rebuilds the history to update instructions should send a mid-conversation system message instead. The difficulty change becomes a new message, and earlier turns stay as they were.

The second trick is an assistant prefill, meaning text supplied as the start of the model's response. Code from Claude Opus 4.5 or earlier replaces prefills with system prompt instructions, such as "Answer as an impatient buyer in two sentences or fewer." Claude Opus 4.5 falls in both groups, so the app makes both changes.